**Briefing: managing Slack workspaces for Claude Tag**

Anthropic's beta Organization API offers these requests for the Slack workspaces an organization uses with Claude Tag:

```
GET  /v1/organizations/claude_tag/slack_workspaces
GET  /v1/organizations/claude_tag/slack_workspaces/{id}
POST /v1/organizations/claude_tag/slack_workspaces/{id}
```

**Finding a workspace.** List Slack Workspaces returns the set-up workspaces that the organization owns, with the most recent `created_at` first. To find one by its Slack identifier, pass `slack_workspace_id`. The `data` field then contains that workspace, or nothing if it is not set up. A workspace belonging to a Slack Enterprise Grid that the organization has connected gives 404 until it is set up.

**Reading its settings.** Get Slack Workspace returns one workspace with a `settings` object. The default response reports what the workspace itself stores, where null marks a setting that is not set on the workspace and is inherited. Passing `include_inherited=true` reports what applies in the workspace once the organization's Slack defaults are taken into account. In both forms, `sources` names the settings level behind each value. Get Slack Channel carries the same `sources` field, and for channels it is the source, not a null check, that shows whether a value is the channel's own or inherited.

**Changing its settings.** Update Slack Workspace applies a partial change to what the workspace stores. An omitted setting keeps its current value. A setting sent as null is cleared, and the workspace inherits it from then on. The request is all or nothing: one refused value means that no setting in the request is stored.